Draft analyst work product, staged for human sign-off and not investment advice, is how the anthropics/financial-services README characterizes what the repository's agents produce. That warning covers the block that closes a valuation with a dated current price, a 12-month target, percentage upside or downside, a rating such as the example's BUY / OUTPERFORM, the methods used with their weights, and a time horizon. The block is the investment recommendation created in Step 6 of Task 3 (Valuation Analysis) of the equity-research plugin's initiating-coverage skill.